**Q: I run a small analytics team and I'm trying to picture where Claude's Skills would fit. What kinds of work are they typically used for?**

The Claude Skills Cookbook sorts its common use cases into three groups.

Financial reporting covers automated quarterly reports, budget variance analysis and investment performance dashboards.

Data analysis covers Excel-based analytics with complex formulas, pivot table generation, and statistical analysis and visualization.

Document automation covers branded presentation generation, report compilation from multiple sources, and cross-format document conversion.

Skills, in the cookbook's definition, are organized packages of instructions, executable code and resources that give Claude specialized capabilities for specific tasks. For an analytics team, the data analysis group is the most direct match.